Samuel, the IT lead at an engineering consultancy, holds an API key and a workspace ID for Claude Platform on AWS, the first-party Anthropic API served on AWS infrastructure. He wants staff requests to go there through the company's Claude apps gateway.

The gateway reaches that platform through the `anthropicAws` provider. Samuel adds this upstream to `gateway.yaml`:

```yaml
upstreams:
  - provider: anthropicAws
    region: us-east-1
    workspace_id: wrkspc_...
    auth:
      api_key: ${ANTHROPIC_AWS_API_KEY}   # sent as x-api-key
```

The `${ANTHROPIC_AWS_API_KEY}` reference reads an environment variable at boot, which keeps the key out of the file, and boot fails if the variable is undefined. The provider requires Claude Code v2.1.198 or later. Earlier gateway releases reject it at boot, so Samuel should check his version first.